The `performance-insights` skill in Anthropic's anthropics/commerce-agents repository has the merchant agent show figures with `present_metrics`, where each pick is a measure a tool returned in the conversation, with its segment. A single date's value, a difference between two series and a projection belong in the text, together with the comparison used and the one caveat that changes how to read the figures. When the movement traces to something operational, the last chip is the hand-off to the flow that acts on it.